**Reporting progress when nothing was held out**

If every case in a Claude app's eval is scored each round and none is kept away from the analyzer that reads failure transcripts, the report has to say how far the scores can be trusted. A gain that persists over repeated runs of the prompts is real, so it can steer further iteration. The headline still should not be published, because no unseen cases back it. The label that per-round scores carry in this situation is **directional**.